Planning the autumn backlog for a museum audio-guide product, a team lead asks which maintenance ticket has a real deadline. One ticket describes a script that writes exhibit blurbs inside an agent's cloud sandbox. It calls the Messages API with a key owned by a partner's Claude organization, and it has never failed.

That ticket does have a date: December 14, 2026. The agent runs on Claude Managed Agents (beta, header `managed-agents-2026-04-01`) in a sandbox with `limited` networking, and the Claude API restricts some calls from such sandboxes. Before December 14, 2026, the API accepts many of the covered calls, including a Messages API call made with another organization's key. The script's clean record is therefore expected and does not exempt it. The team should move the call out of the sandbox before that date. Once rejected, this call returns a 403 error.